Creating a server, validating input, defining enums, annotating types and calling a web API each correspond to an import in the complete example of the Python MCP Server Implementation Guide, part of the mcp-builder skill in `anthropics/skills`. The server class arrives through `from mcp.server.fastmcp import FastMCP`. Validation relies on four names from `pydantic`: `BaseModel`, `Field`, `field_validator` and `ConfigDict`. `Enum` comes from `enum`, and `Optional`, `List`, `Dict` and `Any` come from `typing`. For HTTP requests the example uses a plain `import httpx`.